**Why acceptance alone does not get a proposal into an MCP release**

If merely accepted designs entered stabilization, unfinished specification text and conformance work would compete with bug fixes, and SDK maintainers for the Model Context Protocol (MCP) would lack a concrete target to build and test against. Starting SDK implementation early lowers this risk, although implementation in every SDK is not made a condition of finalizing a SEP. The rule that addresses the problem is the soft freeze requirement in SEP-3398, accepted 2026-10-14: proposals bound for a release must be both Final and merged by then.